Claude Code Action, Anthropic's general-purpose Claude Code action for GitHub pull requests and issues, gives Claude several working abilities. Claude can answer questions by analyzing code and providing explanations. It can implement code changes of simple to moderate scope when someone requests them. It can also perform code reviews, in which it analyzes the changes in a pull request and provides detailed feedback.